# Decision guide: where to keep a Claude Code plugin that runs code

A plugin's location determines which of its components Claude Code loads. Use these questions to choose among the repository, your own `~/.claude/skills/`, and your claude.ai account.

**Should everyone who clones the repository receive it?** Make it project-scope by checking it in. It then loads only after each collaborator passes the workspace trust check, and components that run code are limited further:

- Each MCP server needs individual approval, the same process a project `.mcp.json` goes through.
- Background monitors are not loaded.
- A server packaged as an MCP bundle (`.mcpb` or `.dxt`) is skipped, and so is one declared from a file outside the plugin directory.

**Does it need an MCP server in the repository setup?** That works if you declare the server inline or in a `.mcp.json` kept inside the plugin directory, and collaborators approve it.

**Does it depend on a background monitor or a bundle file, and is it just for you?** Save it under your own `~/.claude/skills/`. The trust check and the component limits above apply to repository content and not to that folder.

**Is it something you or your organization can turn on for a claude.ai account?** It then loads as `<name>@synced`. In terminal sessions signed in with that account (v2.1.273 or later), Claude Code loads its skills, agents, hooks, MCP servers, and LSP servers, granting the trust it gives a marketplace plugin you installed.

| Location | Treatment |
| :- | :- |
| Repository (project scope) | Trust check, per-server MCP approval, no monitors, bundles skipped |
| `~/.claude/skills/` | No trust check or repository limits |
| Synced, in a terminal session | Same trust as an installed marketplace plugin |